The logs of Amara's agent client show failed name lookups for a machine called `acme`. No such machine exists. Her generic URL helper saw `skill://acme/billing/refunds/SKILL.md`, treated the part after the double slash as a hostname, and tried to connect to it.

That address follows SEP-2640, the Model Context Protocol (MCP) Skills Extension (created 2026-04-23, status Final), which serves the files of Agent Skills (directories of agent instructions with a `SKILL.md`) as MCP resources. Under RFC 3986, the first segment of the skill path does occupy the authority component, which explains why a parser reports it as a host. In this convention the segment carries no special semantics, and clients MUST NOT attempt DNS or network resolution of it.

Here `acme` is only the start of the organizational prefix the server chose. Amara should remove the lookup and read the URI from the MCP server with `resources/read`.